Last quarter's promotion at a commercial solar installer drew plenty of clicks and few sales opportunities. Ingrid, who manages marketing there, has to plan the next one, and she also has a customer conference on the calendar.

For the promotion, the Kowalah plugin in the Claude marketplace has a skill called `campaign-planning`. Its description asks, "How do we plan a campaign that actually moves pipeline?", where pipeline means prospective deals in progress. The skill covers who the campaign is for, what it says, which channels it uses, what it costs, who does what, and how the team will know it worked.

The conference is a different matter. The description of `campaign-planning` states that it is not for events and points to `event-programme` for those, so Ingrid should use `campaign-planning` for the promotion only.